**Claude Fable 5.1: prompt cost of one mid-conversation change**

On Claude Fable 5.1, Anthropic priced the prompt side of a single Messages API request after one change to a cached 101,000-token conversation. The October 2026 figures come from the `usage` fields at list prices with the 5-minute cache. A system prompt edit cost $1.26 USD, a mid-conversation system message $0.026 USD, a top-level effort change $1.02 USD, and a per-message effort change $0.025 USD.